# Release briefing: Anthropic Ruby SDK 2.25.0 for two audiences

Version 2.25.0 of the Anthropic Ruby SDK came out on 2026-12-22. Its additions served application developers and administrators differently.

## For developers whose responses hit limits

Resumption means picking up a response that stopped at a limit. The release supported it at three levels:

- **API.** A request continues such a response when the caller sends the `resumption-2026-10-08` beta and turns on `resumption`.
- **Middleware.** The SDK gained `BetaAutoResumeMiddleware`.
- **Threads.** A turn became resumable from its token.

Server timeouts arrived with resumption. The two answer separate questions: `server_timeout_minutes` controls how long the server works on a request, while `resumption` concerns carrying on after a response has stopped at a limit.

## For administrators of Claude Tag Bundles

Two Bundle features landed in this version. One was support for creating a Claude Tag Bundle and renaming it. The other was support for a Bundle's credentials and domains. They came after 2.21.0 (2026-12-14), which had added read-only repositories to Bundles.

## Who should move to it

Upgrade to 2.25.0 if your code needs to continue stopped responses, set a server timeout, resume thread turns by token, create or rename Bundles, or work with Bundle credentials and domains. A project that only needs read-only Bundle repositories has had them since 2.21.0.